**`tool_runner` and `toolRunner`: the default thread**

`tool_runner` (Python) and `toolRunner` (TypeScript) create the beta tool runner, which drives Claude's tool loop. By default the runner places its conversation on a message thread, a beta Messages API feature that briefly stores the conversation on the server so later requests carry only new messages. This default applies when the platform supports threads and the SDK release ships the thread helper: Python `anthropic` 2.2.0 or later, TypeScript `@anthropic-ai/sdk` 1.2.0 or later. The opt-out is passed when the runner is created:

```python
tool_runner(..., thread=False)
```

```typescript
toolRunner({ ..., thread: false })
```